Four complaints land on the desk of a developer who maintains a market-research assistant. Analysts ask how Claude arrived at a conclusion. Hard comparisons come back thin. Routine lookups cost more than they seem worth. During long agent runs, users stare at the screen unsure what is going on.

Each complaint is a reason to adjust thinking, the Claude Platform feature that lets Claude work through a problem before answering. Adjust it when you want to see how an answer was reached, when hard questions get shallow answers, when you pay for more reasoning than routine requests need, or when users can't tell what's happening in long agent tasks.

In the Messages API, `thinking={"type": "adaptive", "display": "summarized"}` returns a readable summary of the reasoning. Raising effort, which controls how readily and deeply Claude thinks, addresses shallow answers, and lowering it addresses routine cost.